**Q: What permission options does the `write` tool have in `anthropic_beta_bedrock_agent`?**

The setting is `tools.agent_toolset_20260401.configs.write.permission_policy`, and it has three optional nested attributes: `always_allow`, `always_ask` and `auto`. The schema lists no fields inside any of the three.

`anthropic_beta_bedrock_agent` is the Anthropic Terraform provider's resource for a Managed Agents agent on Amazon Bedrock. The `write` tool's permission policy controls whether calls to that tool are auto-approved or require confirmation. Beside it, the `write` config has an optional Boolean, `enabled`, which sets whether the tool is available to Claude and overrides the `default_config` setting.